**Share chats is enabled for our org, yet a teammate can't share a conversation where Claude ran some code and built a file. Bug?**

Probably not. In the new unified Claude experience on Enterprise plans, a task that runs code or works with files continues in a cloud sandbox managed by Anthropic. A conversation that has used its sandbox can be shared only when two organization settings are both on: Share chats and Share cloud sessions. The more restrictive setting applies, so having Share chats on isn't enough if Share cloud sessions is off. An admin can check both in Organization settings.